The data-explorer template in the Playground plugin for Claude Code tells Claude to include schema context in a playground's prompt output. Schema context here means table names and column types. The prompt output is the generated text that a user copies from the HTML playground and pastes back into Claude, and the template's stated reason for adding the schema details is to make that prompt self-contained.